BigQuery, Spanner, BigLake and Dataproc are the four Google Cloud services named for workflow orchestration in one Claude marketplace plugin listing. A data engineer whose workflow spans these services can use the plugin's skills to orchestrate it end to end. The listing belongs to Data Agent Kit Starter Pack, a suite of skills for data engineers and database practitioners on Google Cloud.